If you need a Claude Code customization that kicks in by itself yet applies only to one kind of task, compare the three options. CLAUDE.md is present in all conversations, so it isn't limited to a task. A slash command waits for you to type it, so it isn't automatic. The one option that combines both qualities is a skill.